**The wizard found no tools on our internal MCP server. Is my connector broken?**

Not necessarily. Tool discovery in the Claude for Government connector wizard tries to list the tools a server offers so that you can set policy on them, but it's best-effort. It runs from your own browser as the administrator, and many servers can't be reached that way, for example because they require authentication or sit on a private network.

You can always add tools by name on the next step and set policy on them there. For members, Claude Desktop connects to the server directly from each member's device, so the server must be reachable from those devices.